`with client.messages.stream(...) as stream:` is the core of a basic streaming request to the Claude Messages API in the Anthropic Python SDK. The call takes `model`, `messages` and `max_tokens`, and the loop over `stream.text_stream` sits inside the `with` block:

```python
client = anthropic.Anthropic()

with client.messages.stream(
    model="claude-opus-5-6",
    messages=[{"role": "user", "content": "Hello"}],
    max_tokens=256,
) as stream:
    for text in stream.text_stream:
        print(text, end="", flush=True)
```

Each piece of text from `claude-opus-5-6` is printed as it arrives.